**`rbac_groups.delete` (Anthropic Python SDK, beta)**

`client.beta.organization.claude_code.managed_settings.rbac_groups.delete(rbac_group_id)` deletes the Claude Code managed settings that belong to one RBAC (role-based access control) group. The group's ID is its only argument. The call maps to DELETE /v1/organizations/claude_code/managed_settings/rbac_groups/{rbac_group_id}, and its return type is `BetaDeletedClaudeCodeRBACGroupManagedSettings`.

```python
deleted = client.beta.organization.claude_code.managed_settings.rbac_groups.delete(
    rbac_group_id
)
```